An accountant turned automation builder, Elena, notices her agent opening files with short paths like `reports/march.csv` and asks where those paths start from, and whether a full path from the root of the disk would work. Her agent uses the `read` tool of the `agent_toolset_20260401` toolset in Anthropic's beta Managed Agents API.

The tool reads file contents from the location in `file_path`, its required input:

```json
{
  "file_path": "reports/march.csv"
}
```

That path is taken relative to the runner's working directory, the runner being the side that carries out tool calls. Absolute paths are a conditional case: the `read` tool accepts them when the runner permits it. For Elena, a full path works only if her runner allows absolute paths; otherwise the file is addressed relative to the working directory.